Every scanner at Benedikt's company feeds its results into GitHub code scanning, and as the security administrator he wants new tools to do the same. He expects to write a converter for the vulnerability findings that his developers get in Claude Code.

The Claude Security plugin makes that converter unnecessary. After a scan in a Claude Code session, the `CLAUDE-SECURITY-<timestamp>/` results directory, in the folder where Claude Code was started, contains `CLAUDE-SECURITY-RESULTS.sarif`. This file holds the same findings as the scan's report, written as a log in the SARIF 2.1.0 standard format. It is meant for GitHub code scanning and for any other tool that reads the standard.

The scan classifies its findings under their CWE weakness categories, so Benedikt can see which category each one falls under.